Customer-owned storage for Enterprise Frontier Safeguards (EFS, in beta) can be hosted in one AWS account on behalf of several Anthropic organizations. The sharing stops at the account level. Every organization that sends Claude safety data there needs a bucket of its own, and each of those buckets needs its own KMS key. Using a bucket ties it to one organization.